# Case Study: The Missing `Authorization` Header in a Claude Tag Request

Consider a team in a Claude Enterprise organization that uses the Claude Tag API (beta) to give Claude access to a ticketing service. The service needs two headers: an API key in `X-Api-Key` and a token in `Authorization`.

**The setup.** The team adds a `bearer` credential, the type that adds HTTP headers to Claude's request, and stores only the key in it. Claude is left to send `Authorization` itself.

**The symptom.** Requests arrive at the service with the key and without the token.

**The cause.** Whenever Claude's request matches a `bearer`, `basic`, `gcp_service_account_key` or `oauth2_jwt_bearer` credential, Claude Tag strips any `Authorization` header that Claude sent. It does so even when the credential uses a different header, as this one does.

**The fix.** A `bearer` credential's `headers` field is a list, so it can carry both headers:

```json
{
  "type": "bearer",
  "headers": [
    {"name": "X-Api-Key", "value": "YOUR_KEY"},
    {"name": "Authorization", "value": "Bearer YOUR_TOKEN"}
  ]
}
```

Each entry needs a `name` and a secret `value`, and each replaces a header of the same name in Claude's request. The `value` is the complete header value, so the scheme `Bearer` must be typed into it, with no space at the start or end. Names are compared without regard to case and can't repeat, so adding `authorization` as a third entry would be a duplicate.

**What can be verified.** Under `https://api.anthropic.com/v1/organizations/claude_tag/bundles/{bundle_id}`, `GET /credentials/{credential_id}` returns one credential and `GET /credentials` returns a paginated list. Both show the header names, but secret `auth` fields never come back, so a stored token can't be inspected this way.